A purchasing lead is training a new buyer, who asks what details about a winning finishing supplier get passed along to the estimating side. The bid-comparison reference of the `supplier-quote-request` skill in Claude for Manufacturing gives a sample of the sourced outside-processing line handed to the `quote-build` skill:

```
Outside processing — EH-RFQ-0912 line 1, black oxide
  Supplier: Example Finishing (VEND-5120), approved, single source
  Unit price: 3.10 USD at 50; 2.20 USD at 200 — bid SRC-2026-10-14-PN-4471-B-BO/VEND-5120/1, received 2026-10-22
  Tooling: none stated as required · Lead time: 5 working days from receipt of parts
  Valid until: 2026-12-21 · Awarded by Dana Whitfield, 2026-10-27
```

The header names the RFQ line and the process. The supplier appears with its vendor ID, approval status and single-source flag. Next come the unit price and currency at each quantity break, the bid reference and the date received. The last lines give tooling, a lead time counted from a named event (receipt of parts), the validity date, and who awarded the bid and when. This is the shape the cost buildup reads.